**When rediscovered knowledge should become a reference file**

Answering a data question such as "How many users have logged in today?" in BigQuery means working out the table schemas and their relationships anew on each request. Writing the schemas down in a `references/schema.md` file, kept inside the Claude skill, addresses that repetition. Anthropic's skill-creator skill, in the `anthropics/financial-services` repository, offers this as its illustration of a resource that belongs under `references/`, and the example skill is called `big-query`.